**Q: My understanding is that the litigation-legal cold-start interview doesn't ask everyone the same questions, and that it adapts to what kind of litigator you are. Is that right?**

That's correct. The `cold-start-interview` skill in the litigation-legal plugin from anthropics/claude-for-legal opens with Part 0, which covers three things: your role, your side, and an integration check. The interview then branches on two axes. Role can be in-house, firm associate or solo. Side can be plaintiff, defense, both, or varies by matter.

Once Part 0 is done, the skill tells Claude to walk only the sections that match the role you selected. Role determines the structure of the practice profile (the CLAUDE.md file the interview writes), and side determines the vocabulary used for calibration.